**Acquisitions, migrations and sandboxes in Claude sign-in**

Northwind Traders, a fictional company, acquires Contoso Partners, which wants to keep signing in through Microsoft Entra on contoso-partners.com while northwind.com stays on Okta. Another company wants to change sign-in systems one domain at a time, deleting the old system only after its domains have moved. A third wants to try changes on a sandbox domain, perhaps with Okta Preview, without affecting its main domain. All three are served by multiple identity providers, a beta for Claude parent organizations in centralized management on Enterprise plans and Claude Platform.